Enterprise customers set brand constraints for every asset, and the models that earlier orchestrated Magnific's creative tools slipped on them. What changed this, by the company's account, was newer Claude models, with "reliable tool use over long sessions and much stronger instruction following." The same speaker described the latest shift as one "from tools to agents," which needs a strong reasoning and tool-use model at the centre. Those words belong to Francisco Castro, Magnific's VP of Engineering.